A newly hired reliability engineer is asked to investigate shafts that drifted out of tolerance, and he wants to know what he will have in hand at the end.

The `root-cause-capa` skill in Anthropic's Claude for Manufacturing plugin lists its outputs, among them these three. First come ranked candidate root causes, each a chain with For and Against evidence per link, separate Confirm and Kill tests, and one cheapest discriminating test after the list.

Second is the drafted 8D, the eight-discipline corrective action report. It uses the plant's or customer's controlled template captured during `onboarding`, because a controlled document is never house-styled.

Third is an evidence appendix. It holds the aligned timeline with its verified clock skew and residual uncertainty, the computed SPC (statistical process control) view, the lot analysis, the checks that came back clean, the checks that could not run, and every source file cited.